# Textbook Passage: Where an Incomplete Messages Request Is Stopped

A Messages call in the Anthropic Java SDK passes through three hands. A builder produces a `MessageCreateParams`, a client method such as `client.messages().create(...)` sends it, and the Claude API answers with a response that the SDK deserializes into a `Message`. An incomplete request can be stopped by any of the three.

**At the builder.** When a required body parameter or property was never set, `build()` normally throws an `IllegalStateException`. A developer can get past this check by passing `JsonMissing.of()`, a method of `com.anthropic.core.JsonMissing`, to the parameter's builder method. The omission succeeds for only some required parameters, since later stages have their own objections.

**At the client method.** Two parameters, `model` and `maxTokens`, can't be omitted from a Messages request: `create()` and `createStreaming()` each throw an exception if one is missing. These two also refuse substitution. Giving either a `JsonValue`, the SDK's raw JSON type, results in an `AnthropicInvalidDataException` from both methods, because the SDK reads the parameters before sending. A non-null `thinking` value shares that restriction.

**At the API.** The `messages` parameter shows a request traveling further:

```java
MessageCreateParams params = MessageCreateParams.builder()
    .maxTokens(1024L)
    .model(Model.CLAUDE_OPUS_5_6)
    .messages(JsonMissing.of())
    .build();
```

Handed to `create()`, this object draws an error from the Claude API. Handed to `createStreaming()`, it is treated like a missing `model` or `maxTokens`, and the method throws an exception.

| Omitted with `JsonMissing.of()` | `create()` | `createStreaming()` |
|---|---|---|
| `model` | throws | throws |
| `maxTokens` | throws | throws |
| `messages` | error from the API | throws |